An engineer at an insurance company with a Claude Enterprise organization reuses a reporting script from a previous job. It breaks spending down per API key and per workspace, and calculates what share runs in batches. She wants the same dashboard for the claims team.

Those views don't carry over. In a Claude Enterprise organization, the Usage and Cost Analytics API can't split reports by API key, workspace or service tier. The per-key and per-workspace reads don't apply, and neither does the batch share, which depends on the service tier split.

The plan type matters too. On a seat-based plan, both `GET /v1/organizations/analytics/usage` and `GET /v1/organizations/analytics/cost` reflect usage credits only. If her company is on such a plan, the dashboard totals should be read and labeled as usage-credit figures.